`com.anthropic.core.http.StreamResponse` is the Anthropic Java SDK type that carries Claude Message Batches API results. Calling `resultsStreaming` with a batch ID gives a `StreamResponse<MessageBatchIndividualResponse>`. It is declared in a try-with-resources statement, and its `stream()` supplies the responses one at a time.

```java
try (StreamResponse<MessageBatchIndividualResponse> results =
        client.messages().batches().resultsStreaming(batch.id())) {
    results.stream().forEach(response -> System.out.println(response.customId()));
}
```

This example prints the custom ID that each request was given at submission.